**Per-turn policy rechecks in Claude Desktop 19.56994.0**

Claude Desktop 19.56994.0 or later repeats its on-device policy check after each turn once Claude Code has answered that it doesn't apply the managed policy values Claude Desktop sent. As a result, the Code session message about a policy that isn't fully applied can show up partway through a session and not only at the start. When no limit from the organization's policy is missing any longer, a session that showed the message adds "Your organization's policy applies on this computer again."